**Troubleshooting tool search in the Claude Agent SDK**

Tool search defers tool definitions and lets the agent look them up when a task needs them. The entries below apply to the TypeScript and Python SDKs.

**The agent does not discover a tool that is registered.**
Read the tool's description first. A generic line such as "Query Slack" matches few queries. Rewriting it with specific keywords, as in "Search Slack messages by keyword, channel, or date range", makes it match more of them. Next, give the agent context about what exists: add a section to the system prompt that lists the categories of tools available for search. That text belongs in the `systemPrompt` option of `query()` in TypeScript, or in `system_prompt` in Python.

**All tool definitions load upfront and no search happens.**
Check the model. Tool search needs Claude Opus 4, Sonnet 4, Haiku 4.5 or a later model. On Google Cloud's Agent Platform the requirement is Opus 4.5, Sonnet 4.5, Haiku 4.5 or later. With an earlier model the SDK falls back to upfront loading, and `ENABLE_TOOL_SEARCH` cannot change that. The same fallback applies on Microsoft Foundry deployments hosted on Azure. Also confirm that `ENABLE_TOOL_SEARCH` is not `false`, and remember that `auto` keeps search off until the deferrable definitions reach 10% of the context window.

**A run failed and the reason is unclear.**
The result message has a `subtype` field, with values such as `error_during_execution`. Inspect it within the message loop. In Python:

```python
async for message in query(prompt="Find the deploy thread", options=options):
    if isinstance(message, ResultMessage) and message.subtype != "success":
        print(message.subtype)
```

Keep this loop in a `try` block, since a single-shot `query()` raises once the error result has been yielded.